A freelancer on a Pro plan starts a big refactor that fans out across several agents, then runs into his usage limit halfway. He worries the unfinished agents are lost. Claude Code 2.1.271 changed what happens to dynamic workflows in this case: they pause when the limit is hit and continue automatically once it resets. Earlier, the affected agents were dropped.

Two size changes in the same release also affect him. The default dynamic workflow size on Pro plans became small. The guideline for the medium size was lowered as well, from 15 agents to 10. He does not need to restart a paused workflow by hand, since it picks up again at the reset.